Customer-managed encryption keys on a workspace make Claude structured outputs requests with a JSON output schema more likely to get a schema compilation error: the 429 `rate_limit_error` or the 529 `overloaded_error` returned before Claude runs. Two other groups share the higher likelihood, namely requests from an organization with HIPAA readiness enabled and requests on Amazon Bedrock or Claude Models on Google Cloud (Google managed). Using only one schema does not remove the risk, so requests in any of the three groups should be sent more slowly.